**Compaction on demand via Bedrock InvokeModel: beta name and parameter?**

The beta is `compact-2026-09-04`, and the parameter is `compaction={"type": "summarize"}`. Sent together, they ask Claude on Amazon Bedrock to summarize the conversation. In the Anthropic Python SDK, the call goes through the `beta` namespace, and the SDK puts the beta name into the request body, where InvokeModel reads it:

```python
from anthropic import AnthropicBedrock

client = AnthropicBedrock(aws_region="us-west-2")

response = client.beta.messages.create(
    model="global.anthropic.claude-opus-4-6-v1",
    max_tokens=16000,
    betas=["compact-2026-09-04"],
    messages=[
        {"role": "user", "content": "Suggest tables for a library database."},
        {"role": "assistant", "content": "Book, Member, and Loan."},
        {"role": "user", "content": "Now list columns for Loan."},
    ],
    compaction={"type": "summarize"},
)
print(f"Stop reason: {response.stop_reason}")
```

Because Claude Opus 4.6 doesn't support API version `2026-10-21` on Bedrock, install the SDK with `pip install -U "anthropic[bedrock]<2"`.